**After years of running teams, my worry is lost reasoning: a new session or a different repo, and nobody knows why we chose what we chose. How does CodeRabbit handle that?**

CodeRabbit addresses it by building what its Claude Marketplace listing calls shared team context. The Claude-powered code review platform keeps persistent records of three things: decisions, conventions and the intent behind past pull requests (PRs). According to the listing, those records keep every engineer and agent aligned across sessions and across codebases. The alignment claim covers AI agents as well as people, and it extends beyond a single session or a single codebase.